**`NO_PROXY` has no role in an MCP tunnel deployment**

`NO_PROXY` is unnecessary for a Claude Enterprise MCP tunnel stack that Docker Compose runs behind a forward proxy. The stack uses the forward proxy, whose address it reads from `HTTPS_PROXY`, for its connections to Anthropic and for nothing else, so there is no other traffic to exclude. A related recommendation covers forward proxies that require credentials: prefer a rule that lets the tunnel stack through without them.